`first.id` links the second turn to the first in this Python continue request on a Claude API message thread (beta). Here `first` is the turn-1 response, created with `thread={"type": "create"}`, the full conversation and the system prompt.

```python
second = client.beta.messages.create(
    model="claude-opus-5-6",
    max_tokens=1024,
    cache_control={"type": "ephemeral"},
    messages=[
        {"role": "user", "content": "How long does standard shipping usually take?"}
    ],
    thread={"type": "continue", "previous_message_id": first.id},
    betas=["message-threads-2026-08-12"],
)
```

The call omits `system` and `tools` because the thread keeps them. It repeats `model`, `cache_control` and `betas` with their turn-1 values.